After restoring last night's backup, the team behind a dental-office scheduling bot restarts its renewal job. The restored table holds credentials that were already traded in hours ago, and the job is about to submit them.

It should be stopped. In Linked billing on Claude Platform OAuth (a Beta Service), a refresh token is exchanged for a customer's new access token and new refresh token, and each one works once. The lone exception is a single repeat within 30 seconds, which exists so that an app can recover an answer it lost. A refresh token sent again more than 30 seconds after its first use ends the customer's connection, the record tying their Claude organization to the app's user profile, and the customer must be linked again.

Hours-old used tokens are far outside that window. Since the current refresh tokens were lost, those offices need linking again.